`AnalyticsSingleDayActivitySummary` is the per-day object in the `data` array of the Claude API's Get Activity Summaries endpoint (Claude Enterprise plan, `read:analytics` scope). Its `daily_active_user_count` counts users with token consumption on the requested day, `weekly_active_user_count` does so over the 7-day rolling window, and `monthly_active_user_count` over the 30-day rolling window. `assigned_seat_count` gives the seats currently assigned to members, and `pending_invite_count` gives pending invitations to join the organization; both are null on responses scoped to an RBAC group.